Climbers searching a route guide app type things like "crimpy slab with a dyno finish," and the meaning-based search returns routes that have little to do with it. The app relies on text embeddings, numerical representations of text used to measure semantic similarity, and the developer suspects the model handles climbing jargon poorly.

Because Anthropic does not make an embedding model, the place to look on a Claude Platform project is the third-party provider. Two selection factors apply. The first is training data: larger or more domain-specific data generally produces better in-domain embeddings, so the developer should compare how big each model's training dataset is and how relevant it is to this subject. The second is customization. Continued training on private data, such as the app's own route descriptions, or specializing a model for a very specific domain can improve performance on unique vocabularies. Both are tendencies, not guarantees.